Every computer use integration on the Claude API has to read the desktop action Claude requested, such as a click or a screenshot, and then assemble a result for it. Python and TypeScript developers should start with the SDK helper that handles this parsing and result building: the computer toolset class. Note its status, which is beta. The application still supplies the desktop environment in which the actions take place.